The Code tab in Claude Desktop changed how it looks when an administrator has disabled Code. In third-party (3P) deployments, v1.28929.0, released on 2026-08-11, made the tab hidden entirely in that case. Before that version, a disabled Code tab stayed visible to users and was shown greyed out.